# Pairing session: a seat-availability tool in Go

Two developers are giving Claude Opus 5.6 a tool through the Go SDK's tool runner (beta), which runs tools and continues the conversation automatically.

```go
package main

import (
	"context"
	"fmt"
	"log"

	"github.com/anthropics/anthropic-sdk-go/v2"
	"github.com/anthropics/anthropic-sdk-go/v2/toolrunner"
)

type SeatsLeftInput struct {
	Capacity int `json:"capacity" jsonschema:"required,description=Total seats"`
	Booked   int `json:"booked" jsonschema:"required,description=Seats sold"`
}

func main() {
	client := anthropic.NewClient()
	ctx := context.Background()

	seatsLeft, err := toolrunner.NewBetaToolFromJSONSchema(
		"seats_left",
		"Count the seats still available.",
		func(ctx context.Context, input SeatsLeftInput) (anthropic.BetaToolResultBlockParamContentUnion, error) {
			return anthropic.BetaToolResultBlockParamContentUnion{
				OfText: &anthropic.BetaTextBlockParam{Text: fmt.Sprintf("%d", input.Capacity-input.Booked)},
			}, nil
		},
	)
	if err != nil {
		log.Fatal(err)
	}

	runner := client.Beta.Messages.NewToolRunner(
		[]anthropic.BetaTool{seatsLeft},
		anthropic.BetaToolRunnerParams{
			BetaMessageNewParams: anthropic.BetaMessageNewParams{
				Model:     anthropic.ModelClaudeOpus5_6,
				MaxTokens: 1024,
				Messages: []anthropic.BetaMessageParam{
					anthropic.NewBetaUserMessage(anthropic.NewBetaTextBlock(
						"The hall holds 240 and 187 tickets are sold. How many seats remain?",
					)),
				},
			},
		},
	)

	for message, err := range runner.All(ctx) {
		if err != nil {
			log.Fatal(err)
		}
		fmt.Println(message)
	}
}
```

**Ines:** I see two Anthropic imports.

**Tomas:** The module root supplies the client and the types. `NewBetaToolFromJSONSchema` lives in the `toolrunner` subpackage. It takes a name, a description and a handler, and it hands back an error along with the tool, which we test on the next line.

**Ines:** Where did you write the JSON schema?

**Tomas:** Nowhere. The SDK reflects on `SeatsLeftInput`. Both `int` fields turn into `"integer"` properties of an object schema, and the `required` tags produce `"required": ["capacity", "booked"]`.

**Ines:** The answer is a number. Why format it?

**Tomas:** We send text back through the `OfText` field, so the subtraction goes through `fmt.Sprintf("%d", ...)` first. The `nil` after it is the handler's error value.

**Ines:** And the runner's arguments?

**Tomas:** The tool slice comes first and the parameters second, with the request fields nested under `BetaMessageNewParams`. Each step of `runner.All(ctx)` gives us a message and an error, so the loop has its own check.